A kiosk product for hotel lobbies sends Claude guest questions on behalf of many hotels. The first draft labels each call with the hotel's internal account number, which the kiosk itself includes in its request to the backend.

Both choices need changing. On the Claude API, a request is attributed to an end customer through the `anthropic-user-profile-id` header. Its value is the `uprof_` ID of the hotel's user profile (the record created for that customer with `POST /v1/user_profiles`), not the vendor's own account number.

The ID must also come from the backend's own record of the signed-in hotel, never from a value the kiosk sends. Otherwise one hotel could send requests under another's user profile.

The header belongs on every request made for that hotel. That includes token counting, Message Batches and OpenAI SDK compatibility requests, not only Messages calls.